The logs of a library's book-recommendation bot show requests with no earlier reasoning in them. The developer is testing whether history edits cost the bot its reasoning and wonders what these requests tell her.

On Claude Fable 5.1, the Claude API's preserved thinking check compares each replayed `thinking` block with the conversation that produced it. A request without such a block gives it nothing to verify, and there are three reasons this happens.

First, the opening request of any conversation replays nothing by definition. Second, an adaptive-thinking model may answer a short turn with no thinking block, as Claude Fable 5.1 often does at its default effort. Third, application code that strips thinking before sending leaves nothing to check. She should work out which applies and count the `thinking` blocks in her captured assistant turns before replaying.